**New to this: what does a single entry in the On-Call Kit's paging log look like?**

Each entry in `templates/paging-log.md`, from Anthropic's anthropics/oncall-kit repository, opens with a heading that gives the timestamp, the signal and the decision. Double braces mark placeholders to fill in:

```
## {{ts}} · {{signal}} · DECISION: {{page @handle / no-page → morning log}}
```

The DECISION takes one of two forms: "page @handle", naming who was paged, or "no-page → morning log". Five bulleted fields come after the heading, in this order: Values, Clause, Ambiguity, Ladder and Links. Claude writes one such entry for every page or no-page decision.